Whenever Mateo moves to an Opus model, he retypes the same request: hand implementation to subagents and keep the main conversation for planning. He would like that to happen by itself for any Opus version.

A `PostModelSwitch` hook in Claude Code v2.1.251 or later does it. The matcher follows the `PreModelSwitch` rules (exact name, `|`-separated list, or regular expression), and Claude Code compares it with the canonical name of the model the session switched to. The pattern `.*opus.*` catches every Opus model:

```json
{
  "hooks": {
    "PostModelSwitch": [
      {
        "matcher": ".*opus.*",
        "hooks": [
          {
            "type": "command",
            "command": "echo 'On Opus, delegate implementation work to subagents and keep this conversation for planning and review.'"
          }
        ]
      }
    ]
  }
}
```

To test it, Mateo runs `/model opus` from a Sonnet session and asks Claude what guidance it has about the current model.